**Q: Wouldn't it be tidier to have Claude Cowork write one end-of-sprint doc covering the retro and the on-call notes together?**

Ask for two documents instead. The sprint retro and the on-call handoff serve different purposes: the retro is a conversation, and the handoff is operational. Mixing them buries both. One Claude Cowork prompt can still request the pair, as long as it names them as separate outputs, for example: "Write the sprint retro (shipped, slipped with reasons, themes worth discussing) and a separate on-call handoff (open alerts, toil, what the next rotation should watch)." The team then has themes to discuss, and the incoming rotation has its own list of what to watch.